Should a 404 be final? A developer building the review queue for a moving-company estimate assistant has coded it so that any flagged chat returning "not found" is dropped for good, and she is starting to doubt that choice.

For 404 errors on Safety Cases API message reads (requests to read a flagged message on Claude Platform), the first steps are to check the requests against the limits on message reads and to try again later. When only some reads fail, the error can be temporary, so the queue should schedule another attempt. What follows depends on the pattern. If every read continues to return 404, she contacts her Anthropic account team. If a single message stays unreadable, she investigates it another way, using its Transcript when the workspace has a Case bucket or her own logs when there is no Transcript.